# A planning conversation: four services, one Claude API version upgrade

Two engineers are scoping a move to API version `2026-10-21` for services written in TypeScript, C#, Java and Ruby.

**Mara:** I heard the Claude API SDKs changed license. From when?

**Idris:** From the first releases that use `2026-10-21`. Those and the `ant` CLI are under the Apache License, Version 2.0. That includes `@anthropic-ai/sdk` 1.0.0, C# `Anthropic` 13.0.0, Python `anthropic` 2.0.0 and `ant` 2.0.0. Older releases stay MIT.

**Mara:** Our TypeScript service also has `@anthropic-ai/vertex-sdk`.

**Idris:** It changes license in its own 1.0.0 release, like `@anthropic-ai/bedrock-sdk`, `@anthropic-ai/foundry-sdk`, `@anthropic-ai/aws-sdk` and `@anthropic-ai/google-cloud-sdk`. Move it to v1 in the same upgrade. Otherwise the package manager installs a second, older copy of `@anthropic-ai/sdk` for it.

**Mara:** And the C# service, which uses `Anthropic.Aws`?

**Idris:** Again 1.0.0, and that version needs `Anthropic` 13.0.0. `Anthropic.Bedrock`, `Anthropic.Vertex`, `Anthropic.Foundry`, `Anthropic.GoogleCloud` and `Anthropic.Mcp` follow the same pattern.

**Mara:** Do I need a list like that for Java?

**Idris:** No. All `com.anthropic` artifacts are covered by the license change that comes with the Java release for this API version.

**Mara:** The Ruby service logs `Anthropic::BedrockClient::DEFAULT_VERSION` at startup.

**Idris:** That line has to change. The Ruby release for `2026-10-21` removes the constant, along with `Anthropic::VertexClient::DEFAULT_VERSION`, so search for both.